Diminishing returns and occasional overthinking are the risks that come with one effort level on Claude Opus 4.8, even though the same level can deliver performance gains in some use cases. The sensible approach is to run a test on tasks that demand a lot of intelligence. The level in question is `max`, a value of the effort parameter, which tunes Claude's intelligence versus the tokens it spends.